**Preflight checklist for a lead agent's `multiagent` config (Claude Managed Agents, Python SDK, beta)**

Run through these items before creating a lead agent, the coordinator that delegates to other agents within one Claude Managed Agents session. The Python SDK adds the `managed-agents-2026-04-01` beta header to `client.beta.agents.*` calls automatically. The checklist refers to these two arguments of the lead's `client.beta.agents.create` call:

```python
tools=[{"type": "agent_toolset_20260401",
        "default_config": {"permission_policy": {"type": "auto"}},
        "configs": [{"name": n, "enabled": False} for n in ("web_fetch", "web_search")]}],
multiagent={"type": "multiagent_20261001",
            "subagents": {"type": "enabled",
                          "predefined_agents": [reviewer.id, test_writer.id, {"type": "self"}],
                          "inline_agents": {"type": "disabled"}},
            "workflows": {"type": "enabled",
                          "predefined_agents": [reviewer.id],
                          "inline_agents": {"type": "disabled"}}},
```

1. **Do the specialists exist yet?** `reviewer.id` and `test_writer.id` come from earlier `client.beta.agents.create` calls, so the lead is created last. The IDs go into `predefined_agents` as plain values, alongside the object `{"type": "self"}`, which rosters the lead itself.
2. **Is `inline_agents` disabled twice?** `subagents` and `workflows` each hold their own `inline_agents` setting. To keep the lead to the agents it lists, write `{"type": "disabled"}` in both places.
3. **Does each roster hold the agents meant for it?** The two lists need not match. Here direct delegation can reach the reviewer, the test writer and a copy of the lead, while workflow runs, which handle work with many pieces, draw on the reviewer alone.
4. **Is the permission policy in the right spot?** `"permission_policy": {"type": "auto"}` belongs inside `default_config` of the `agent_toolset_20260401` entry. In this code-review team the reviewer and the test writer carry the same setting in their own tool entries.
5. **Are the lead's web tools off?** The engineering lead turns off `web_fetch` and `web_search` with two `configs` entries.